When the Zoom API answers with HTTP 429, meaning the caller is rate limited, one approach is to pause and try again with a wait that grows exponentially with the attempt index `i`:

```javascript
await sleep(Math.pow(2, i) * 1000);
```

Errors with any other status are not retried and are thrown again to the caller. The number of tries defaults to 3, set by `retries = 3`. The wrapper implementing this is `retryRequest`, shown in "Backend Automation with Server-to-Server OAuth", a guide in the Zoom plugin for Claude.